**What deleting a group's Claude Code managed settings also does**

Removing an RBAC Group's Claude Code managed settings through the Claude beta API drops that group from `rbac_group_order` as well. The request is `DELETE /v1/organizations/claude_code/managed_settings/rbac_groups/{rbac_group_id}`, known as Delete RBAC Group Claude Code Managed Settings. On the same path, `POST` either creates the group's settings or replaces the ones it has (Set RBAC Group Claude Code Managed Settings), and `GET` reads them (Get RBAC Group Claude Code Managed Settings).